Two Ruby services at a parking-app company each keep a pasted copy of the same coding helper's model and instructions, and the copies have drifted apart. Claude Managed Agents replaces the copies with an agent: a reusable, versioned object made once with `client.beta.agents.create`.

```ruby
agent = client.beta.agents.create(
  name: "Parking Code Helper",
  model: :"claude-opus-5-6",
  system_: "You are a helpful coding assistant.",
  tools: [{
    type: "agent_toolset_20260401",
    configs: [
      {name: "web_fetch", enabled: false},
      {name: "web_search", enabled: false}
    ]
  }]
)
```

The `model:` value is a Symbol. The system prompt keyword is `system_:`, whose trailing underscore avoids shadowing `Kernel#system`. The `tools:` array here uses the agent toolset with both web tools off, because the job does not need the web.

Both services later start sessions by referencing `agent.id` and `agent.version`. The create call belongs in setup, outside the request path.